**Zoom events for recordings and users**

An integration that needs to know when a Zoom cloud recording is ready can subscribe to `recording.completed`. Changes involving users have two events of their own: adding a new user is reported as `user.created`, while a change to a user's details is reported as `user.updated`. Alongside the meeting events, these three appear in the common events table of `setup-zoom-websockets`, the WebSockets reference skill in the partner-built Zoom plugin for Claude.